Code Mode, the experimental Claude Code feature in which Claude writes JavaScript that makes several tool calls in one step, has a model requirement. It needs Claude Opus 5.5, Sonnet 5.5, Haiku 5.5, Fable 5.2, or a later model. When the model is selected by a deployment name or an application inference profile, that name has to point to one of these models. Whoever manages the name is the person to ask.